A cabinetmaker is short for Friday's wages, and his largest unpaid bill belongs to a builder who is unlikely to pay for weeks. Chasing that bill looks like the obvious fix, yet the money would arrive too late.

The plan-payroll skill in Anthropic's Small Business plugin addresses timing directly. After the invoice-chase skill ranks overdue invoices, Claude is told to tie that ranking back to the cash forecast from Step 1. It shows what gets collected inside the horizon, meaning the forecast window, and whether that amount actually closes the payroll gap.

When the collections do not help, Claude is to state that. The skill's own wording is: "A reminder that pays in 45 days does nothing for a Friday run — say so." The cabinetmaker learns whether the expected payments cover Friday or leave the shortfall open.